A backend developer at a ticket-selling company sends her service's telemetry to Honeycomb and has already connected Claude to it through the Honeycomb MCP server. She wonders whether something ready-made exists for the work around that connection, such as writing good queries or chasing down a production problem.

The Claude plugin marketplace on claude.com lists a plugin named Honeycomb for this. It provides skills, agents and workflows for Honeycomb observability in five areas: query patterns, production investigations, SLOs, OpenTelemetry instrumentation and Beeline migration. The listing describes the plugin as "Designed to complement the Honeycomb MCP server," so it is meant to be used alongside the server she already has. She can get it through the "Add to Claude" link on its page, at claude.com/marketplace/plugins/honeycomb.